A golf course's tee-time app, written in C#, has Claude compose course-condition notices, and a Go service handles tournament recaps. The developer assumed she would have to wrap every Claude call to get its trace records into her pipeline, and she wonders how to direct them somewhere particular.

No wrapping is needed. The Anthropic SDK delivers its OpenTelemetry spans to the tracer provider that the application registered, so the SDK calls stay the same. A tracer provider is the object that creates spans and passes them to an exporter, and it must be registered before the first call to be traced.

Choosing which provider gets the spans is a separate setting whose name depends on the language:

- C#: `AddSource("com.anthropic.sdk.csharp*")`
- Go: `option.WithTracerProvider()`
- Python: `tracer_provider`
- TypeScript, Java and PHP: `tracerProvider`
- Rust: `OpenTelemetry::tracer_provider()`

The first two entries cover her app and her service.